# Model changes in Claude Code, February 19 to March 4, 2026

Three Claude Code releases in this period changed which models people worked with and how those models were configured.

The first change concerned the 1M context window, the largest amount of conversation and material a model can hold at once. Version 2.1.49 (February 19, 2026) announced that Sonnet 4.5 with 1M context was being removed from the Max plan. Its replacement was Sonnet 4.6, which had gained 1M context, and Max users were asked to make the switch themselves in `/model`. A day later, version 2.1.50 (February 20, 2026) gave Opus 4.6 in fast mode the full 1M context window. That release also introduced the environment variable `CLAUDE_CODE_DISABLE_1M_CONTEXT` for anyone who wanted 1M context window support turned off.

Version 2.1.68 (March 4, 2026) retired two older models. Opus 4 and Opus 4.1 were removed from Claude Code on the first-party API. This move needed no action from the user: anyone who had pinned one of those models was moved to Opus 4.6 automatically.

The same release adjusted effort, the setting that trades speed against thoroughness. For Max and Team subscribers, Opus 4.6 began defaulting to medium effort, which was described as working well for most tasks and as the sweet spot between the two goals. There were two ways to depart from that default. The `/model` command changed the setting at any time, while the re-introduced keyword "ultrathink" enabled high effort for the next turn.